List Bundle Domains, a beta Claude Tag endpoint of the Claude API, shows in its example response one Bundle Domain, an entry in a Bundle's list of allowed or blocked hosts. Its action is `allow`, and it matches host `example.com`, methods `GET`, `HEAD` and `OPTIONS`, path pattern `^/docs(/|$)` and port 443. An excerpt:

```json
"action": {"type": "allow"},
"match": {
  "condition": null,
  "hosts": ["example.com"],
  "methods": ["GET", "HEAD", "OPTIONS"],
  "path_patterns": ["^/docs(/|$)"],
  "ports": [443]
},
"read_only": false
```